**Q: Beginner here. In the TypeScript Agent SDK, how do I feed user messages into a session, and how do I shut everything down when I'm finished?**

Those are two methods on the `Query` object returned by `query()`. `streamInput(stream)` takes an `AsyncIterable<SDKUserMessage>` and streams those user messages to the session. When your stream ends, the SDK closes the session's input, so keep the iterable open for as long as you plan to send messages through it.

`close()` is the hard stop. It forcefully ends the query, terminates the underlying process and cleans up all resources. It returns `void`, so there is no promise to await.

```typescript
// messages is an AsyncIterable<SDKUserMessage>
await q.streamInput(messages);

// to force a shutdown:
q.close();
```